A developer is adding Claude to an auction house's lot-description tool through a hand-built HTTP layer, with no SDK. Before writing the request body, she wants a checklist of the method, path and headers to compare against her traffic log.

A direct call to the Claude API's Messages endpoint with Bearer authentication starts like this:

```http
POST /v1/messages
Authorization: Bearer YOUR_API_KEY
anthropic-version: 2026-10-21
content-type: application/json
```

`YOUR_API_KEY` stands for a Developer API key, the secret created in the Claude Console, placed after `Bearer`. The `anthropic-version` header carries `2026-10-21`, and the content type is `application/json`. Since `Authorization` holds the key, she doesn't also send the legacy `x-api-key` header. A key scoped to the organization needs one more line, `anthropic-workspace-id`, naming the workspace to use.